**Woke my machine and one background session is frozen. It was halfway through a response. Do I kill it and redo the prompt?**

Open it first. A Claude Code background session that was in the middle of a response when the machine went to sleep can return unresponsive, and opening it is the recovery step. Run `claude agents` to bring up agent view (research preview) and open the stuck session.

The supervisor, the separate process that runs background sessions, restarts the process of a session that has stopped responding once you open it. The session then picks up the interrupted response at the point where it broke off, so you don't have to send the prompt again.